Two rounds into tuning a warehouse inventory assistant on the Claude API, a developer has rewritten the same system-prompt sentence twice: "Look up stock before answering." The eval score has barely moved, and he is drafting a third version.

In eval hill-climbing, the cycle of running an eval, studying failures, changing something and rerunning, the prompt sentence is only one lever. Especially in early rounds, it is fine to propose a different lever entirely, such as a tool description or an API parameter, in place of another wording. Such a round explores where the headroom is, and that knowledge can justify its cost.

For this app, the next round could leave the sentence alone and rewrite the stock-lookup tool's description to say when it applies. Another round could try a different `effort` setting. Each is its own single change, scored with a full eval run.